**Q: A colleague suggested I remove Claude for M365 and install it again. I have months of conversations in there and I'm nervous. Will I lose them?**

You won't. Uninstalling and reinstalling the same Claude for M365 add-in leaves its stored data intact, chat history included. The data lives in the browser storage of the webview (embedded browser) that Office provides, and that storage belongs to the address `https://pivot.claude.ai` rather than to the installed add-in. After the reinstall, Office opens the same address and the add-in finds the same store.

This holds on the same device and profile. Rebuilding, reimaging, or wiping the profile does destroy the data, so export it before any of those.